**What prompt sits behind Claude Opus 5.5 on claude.ai?**

Suppose a teammate chats with Claude Opus 5.5 on claude.ai and asks which system prompt applies to that conversation. The answer is public. Anthropic has released the text that Claude Opus 5.5 uses on claude.ai and in the Claude apps, and it is filed under system prompts in the release notes for Claude Platform. The address ends in the model's ID: https://platform.claude.com/docs/en/release-notes/system-prompts/claude-opus-5-5. On the Claude Opus 5.5 model overview, the link to it is labeled "System prompt".